**Q: I copied `WorkspaceId` from our C# code into a Go service, figuring the names match across Anthropic's Google Cloud clients. They do, right?**

They differ by one letter's case. For Claude Models on Google Cloud (Anthropic managed), whose SDK clients are in beta, Go spells it `WorkspaceID` with a capital D, alongside `Project`. C# spells it `WorkspaceId`, alongside `Project`, and both are set on `GoogleCloudClientOptions`. Java uses methods: call `.project()` and `.workspaceId()` on `GoogleCloudBackend.builder().fromEnv()`.

| Language | Project | Workspace |
|---|---|---|
| Go | `Project` | `WorkspaceID` |
| C# | `Project` | `WorkspaceId` |
| Java | `.project()` | `.workspaceId()` |

In all three languages, a value set in code takes precedence over `ANTHROPIC_GOOGLE_CLOUD_PROJECT` or `ANTHROPIC_GOOGLE_CLOUD_WORKSPACE_ID` in the environment.